**How to update hooks and MCP configuration for Claude Code 2.1.280**

Claude Code 2.1.280 changed several things that matter to people who write hooks, run a self-hosted runner or connect MCP servers. Work through these steps when moving to that version.

1. **Replace agent-type `PermissionRequest` hooks.** An agent-type hook no longer runs on `PermissionRequest`, since its answer could never allow or deny the request. Claude Code now shows an error that points to command or http hooks. Rewrite any such hook as one of those two types.

2. **Read timeout notices for the command name.** When a UserPromptSubmit hook times out, both the timeout notice and the debug log now name the hook command that timed out.

3. **Use the new telemetry data.** The OpenTelemetry event `hook_execution_complete` gained hook output sizes and the number of oversized outputs that were saved to a file.

4. **Check git use on self-hosted runners.** Git inside the runner's lifecycle hooks now ignores hook folders and programs named in the runner's shared git files. If a lifecycle hook uses a local-path remote or a `git://` remote, it now needs `GIT_ALLOW_PROTOCOL`.

5. **Decide whether the MCP description cap suits your servers.** MCP tool descriptions and server instructions are capped at 2,048 characters. The environment variable `CLAUDE_CODE_MAX_MCP_DESCRIPTION_LENGTH`, added in 2.1.280, changes that cap. It affects every MCP server in the session, so choose a value with all of them in mind.